# Briefing: Tailoring a Comps Analysis to an Industry

**Subject:** guidance from the comps-analysis skill in Anthropic's financial-services GitHub repository on adapting a comparable company analysis ("comps") to a sector.

**Default position.** According to the skill, core metrics are enough for most comps, and sector metrics are added only when critical to the analysis.

**Optional metrics by sector.**
- Manufacturing: Asset Turnover, Inventory Turns, Backlog
- Healthcare: R&D/Revenue, Pipeline Value, Patent Timeline
- E-commerce: GMV (gross merchandise value), Take Rate, Active Buyers
- Financial Services: ROE (return on equity), Net Interest Margin, Efficiency Ratio
- Software/SaaS: ARR (annual recurring revenue), Net Dollar Retention, Rule of 40

**Triggers for expanding the template.** Seasonality is the reason to show quarterly figures alongside last-twelve-months (LTM) figures. Free cash flow (FCF) metrics earn a place when cash generation is the key story. A peer group larger than 5 companies warrants additional statistics rows. Industry-specific metrics, with Rule of 40 for SaaS as the skill's example, are likewise included only when needed.

**Valuation warnings.** Margins that don't make sense for the industry are a red flag. So is a price-to-earnings (P/E) ratio above 100x that lacks a hypergrowth story. A company whose EBITDA (earnings before interest, taxes, depreciation and amortization) is negative should be valued on revenue multiples, and applying EBITDA multiples to it is the third valuation flag.

**Peer selection warnings.** The skill warns against labeling materially different business models as "comps" and against combining pure-play (single-business) companies with conglomerates. Companies with different fiscal year ends are also flagged, because the mismatch causes timing problems.